# Annotated exchange: one request, one record, no bucket yet

The Python SDK call below registers a Google Cloud Storage bucket for customer-owned storage, a feature of Enterprise Frontier Safeguards, which is in beta.

```python
client = anthropic.Anthropic()

storage = client.beta.organization.external_storage.create(
    display_name="Claude retention",
    provider_config={
        "type": "gcp",
        "project_number": "123456789012",
        "bucket_name": "acme-claude-retention",
        "region": "us-east5",
    },
)

print(f"id: {storage.id}")
print(f"status: {storage.status.type}")
```

With these values, the output looks like this:

```text
id: estrg_01SDCCSbTxrXDpWc1phhtcfK
status: pending_configuration
```

**Note 1: what now exists.** The call created an External Storage, the record that Anthropic keeps of your bucket. In the Claude Console the same record is called a storage destination. Google Cloud is untouched at this point. The record's purpose is to let the Console fill in the Terraform commands that build the bucket.

**Note 2: what the response holds.** The object's `type` is `external_storage`. A fresh record has `status.type` set to `pending_configuration` and a null `setup_template_version`. The remaining fields are `display_name`, `user_profile_id`, `provider_config`, `created_at` and `updated_at`. Save the `id`, because later setup steps use it.

**Note 3: what the response lacks.** No Terraform file comes back from the API. Open the Data retention page in the Claude Console, in the Anthropic organization that registered the bucket, and select **Organization** at the top. Click **Finish setup** next to the bucket, choose **Terraform**, type the project's ID, and save `customer-bucket-setup-gcs.tf` into an empty folder.